To log how many bytes were stored and which ID was assigned after sending a PDF to Claude Platform, read two attributes of the upload result: `size_bytes` for the byte count and `id` for the file ID.

```python
import anthropic
from pathlib import Path

client = anthropic.Anthropic()
uploaded = client.files.upload(file=Path("report.pdf"))
print(uploaded.id, uploaded.size_bytes)
```

Passing the tuple `("report.pdf", open("report.pdf", "rb"), "application/pdf")` as `file` is the alternative. The method producing this result is the Files API's `client.files.upload`, which requires Anthropic Python SDK 0.124.0 or later.